**Q: One of our admins pinned an artifact to the top of the shared list. Does that show up in Claude's audit feed, and did it expose the artifact to more people?**

It shows up, and access did not widen. The Compliance API activity feed, `GET /v1/compliance/activities`, records it as `claude_artifact_organization_pin_updated` (object name `ClaudeArtifactOrganizationPinUpdated`). The activity means either that an artifact was pinned so members see it first among the organization's shared artifacts, or that the pin was removed. The `action` field tells you which, with the values `"pinned"`, `"unpinned"` and `"unspecified"`. Pinning leaves the set of people who can open the artifact unchanged. To list only these events, filter by type:

```
GET /v1/compliance/activities?activity_types[]=claude_artifact_organization_pin_updated
```